**Safety Case reads missing from audit logs**

*Odd one. With Claude Models on Google Cloud (Anthropic managed), our logs show when an admin responded to a Safety Case, but never when anyone viewed one. Why?*

The Safety Cases API routes are split across two audit log types. Google Cloud sends `POST /v1/compliance/review/cases/{id}/respond` to Admin Activity audit logs, which is the entry you're seeing. The read routes go to Data Access logs:

```
GET /v1/compliance/review/cases
GET /v1/compliance/review/cases/{id}
GET /v1/compliance/review/notices
GET /v1/compliance/review/items/{id}
```

Data Access logs are disabled by default, which likely explains the gap. Turn them on to capture these reads.